**Q: What breaks if I remove `file-history/`, `tasks/`, and `backups/` from `~/.claude/`?**

Each directory takes different Claude Code data with it:

- **`~/.claude/file-history/`**: you lose checkpoint restore for past sessions. You also lose any `.env` copies from git worktrees that have been removed.
- **`~/.claude/tasks/`**: you lose your task lists, and that includes any list still in use.
- **`~/.claude/backups/`**: you lose the earlier copies that you can restore `~/.claude.json` from.

All three are application data that you are allowed to delete manually. Before doing so, consider whether you still need one of those `.env` copies or a task list that is active. Don't confuse `backups/` with `~/.claude.json` itself, which you should not delete.